An organization can own a Slack workspace in the Claude Tag API without having connected that workspace directly. This happens when the workspace belongs to a company-wide group of workspaces that the organization is actively connected to, and no other organization has connected it. Once set up, it behaves as every other workspace does. Slack calls the grouping an Enterprise Grid, and the Claude Tag API, a beta for Claude Enterprise organizations, neither exposes the Grid as a resource nor assigns it an ID.